**PDF sources supported by the PDF Viewer plugin**

Anthropic's PDF Viewer plugin, in the anthropics/knowledge-work-plugins repository, opens PDFs from three kinds of location. Local files are given as file paths in the working directory. arXiv is supported as well, and its `/abs/` URLs convert to PDF automatically. Any direct HTTPS PDF URL also works, such as one from bioRxiv, Zenodo or OSF, provided the user supplies the PDF link rather than the landing page.